Turning workflows on for an agent at noon does nothing for a session that began in the morning, when they were off. To try the new behavior, the developer creates a new session from the updated agent. In Claude Managed Agents (beta), existing sessions are unaffected by changes to the agent because each one holds a copy, made when it was created, of the agent's dynamic workflows setting (the `workflows` member that lets the agent write workflows and start runs).